A landscaping company owner named Tobias is ready to sort through applicants and wonders where the list of job requirements is supposed to come from.

The hiring-screener skill in Anthropic's Small Business plugin calls that list the rubric and takes it from three places, in order of preference. First is the `job-post-builder` skill, which produces the post, the structured interview guide and the scoring rubric together; if it ran, the rubric already exists and is already agreed. Second, the rubric is derived from the job post: Claude pulls out every stated requirement, responsibility and preference and shows the result back for correction. Third, it is built with the owner on the spot through fifteen minutes of questions, which is used only when there is no post. Tobias wrote his own post, so the second route applies, and he gets to correct the extracted list.